A language-tutoring site decides what to tell a school whose Claude calls are refused by searching the error text for words like "limit." The developer wants a field to match on instead.

With linked billing on Claude Platform OAuth (in beta), where requests are charged to a customer's Claude organization, `/v1/messages` puts the code in `error.details.error_code` and the request ID in the `request-id` header. A refusal looks like this:

```json
{
  "type": "error",
  "error": {
    "type": "billing_error",
    "message": "...",
    "details": {
      "error_code": "linked_organization_spend_limit_reached"
    }
  }
}
```

The site can branch on that `error_code` value. The linked billing `401` and `503` errors carry no error code, so the handler needs a second path for them on `/v1/messages`: match on the HTTP status together with `error.type`.